**ZDR for Claude Code: fixes that don't restore GitHub linking**

Zero data retention (ZDR) for Claude Code blocks the Claude GitHub App from being linked to a Claude organization, and the usual remedies leave that block in place. Changing roles on GitHub does not help. Adjusting app permissions on GitHub does not help either, and neither does disconnecting GitHub and connecting it again. The restriction belongs to ZDR, so these GitHub-side changes don't reach it.